An energy analyst has built a chart where each country's bar is divided into eleven fuel types piled on top of one another. Her colleagues complain that they cannot tell which country uses more of the fuels sitting in the middle.

This problem is named in the data-visualization skill, part of the Data Analyst plugin in Anthropic's knowledge-work-plugins repository. Its list of charts to avoid includes the stacked bar with many categories, because the middle segments are hard to compare. The skill gives two replacements. One is small multiples, a grid of small plots, such as one per fuel. The other is grouped bars, which stand side by side. The warning concerns the many-category case; the same skill still names the stacked bar as its best chart for part-to-whole composition.